**`mcp.server.fastmcp.prompts.base` (Python)**

`base`, imported from `mcp.server.fastmcp.prompts`, provides the base message types used when writing prompts in a Python MCP server. A prompt is a pre-built instruction that the server returns to clients as a list of messages. `base.Message` appears in the prompt function's return annotation, `list[base.Message]`, while `base.UserMessage` wraps prompt text as a user message.

```python
from mcp.server.fastmcp.prompts import base
```